Two contractors on a mobile app disagree. One starts Claude Code with `--worktree`, and the other makes directories with `git worktree add` because she believes a hand-made copy is completely cut off from the main project.

Neither method gives total separation. A git worktree has its own files and branch, but in Claude Code it shares four things with the main checkout, however it was created:

* The repository's `.git` directory, which git commands in the worktree write to.
* Project-scope plugins, in a CLI session, when the worktree's `.claude/settings.json` enables them.
* Bash permission approvals, saved to the main checkout's `.claude/settings.local.json`, except on Windows and in other cases where Claude Code doesn't use the repository root.
* Untracked skills, agents and commands, when the worktree has no such `.claude` directory of its own. For skills this requires Claude Code v2.1.277 or later.